Lena wants every file Claude touches to be formatted by her team's script, in any repository, without copying that script into each one. The script should travel with the add-on that her teammates install.

A Claude Code plugin can bundle the script and call it from a hook, a handler that runs automatically at a lifecycle event. This is the plugin's `hooks/hooks.json`:

```json
{
  "description": "Automatic code formatting",
  "hooks": {
    "PostToolUse": [
      {
        "matcher": "Write|Edit",
        "hooks": [
          {
            "type": "command",
            "command": "${CLAUDE_PLUGIN_ROOT}/scripts/format.sh",
            "args": [],
            "timeout": 30
          }
        ]
      }
    ]
  }
}
```

`PostToolUse` with the matcher `Write|Edit` fires after Write or Edit tool calls. `${CLAUDE_PLUGIN_ROOT}` resolves to the plugin's installation directory, where `scripts/format.sh` lives. Once the plugin is enabled, this hook merges with each teammate's user and project hooks.